**The request struct in the Anthropic Go SDK types a field as an integer, and I need to send a float. Do I have to hand-build the HTTP body?**

You don't. Request structs have a `.SetExtraFields(map[string]any)` method, which puts non-conforming fields into the request body. When an extra key matches a field that the struct already defines, the extra value overwrites it. That lets you swap the type of one field. Here `p` stands for a request struct whose `x` is normally an int:

```go
p.SetExtraFields(map[string]any{
	"x": 0.01, // goes out as a float
})
```

One caution applies: for security reasons, pass only trusted data to `SetExtraFields`.